Reformatting cannot repair a record whose key is simply missing from the other side of a join, because the open matter is why it is missing. The useful output is a list of such records with quantities and dates, plus a statement of whether the evidence points to an unauthorized job, a later-deleted work order or exports from different dates, reached only after the date window has been checked. Claude for Manufacturing's `data-consolidate` skill takes this approach, with no automatic fix, for Class 1 orphan records.